An escape-room company keeps its puzzle designs as PDFs and its game masters' hint sheets as plain text files. Its Ruby admin tool needs to send both to Claude, and the developer is unsure where to say what kind of file each one is.

The Anthropic Ruby SDK describes an upload to the Claude Files API with `Anthropic::FilePart.new`. Its first argument is the thing being uploaded, and the `content_type:` keyword carries the MIME type, the label that identifies the format: `"application/pdf"` for a PDF, `"text/plain"` for text.

```ruby
require "pathname"

design = client.files.upload(
  file: Anthropic::FilePart.new(Pathname("vault-room.pdf"), content_type: "application/pdf")
)
hints = client.files.upload(
  file: Anthropic::FilePart.new(Pathname("vault-hints.txt"), content_type: "text/plain")
)
```

Both first arguments are `Pathname` objects because a plain `String` would be sent as the contents themselves. These calls need SDK 1.64.0 or later and no beta header.